READMEs, type signatures and docstrings make codebases legible, and Anthropic's data team credits that legibility as part of why coding agents do well. For a warehouse to reach the same legibility for analytics agents, the team sets one condition: table and column descriptions, canonical metric definitions, grain documentation (what one row represents), valid value ranges, lineage, ownership and model tiering must get the same rigor as the transformations. In "How Anthropic enables self-service data analytics with Claude" (June 3, 2026), this practice is called treating metadata as a first-class product.